**`PostToolUseFailure`, `TaskCreated` and `TaskCompleted` with `ok: false`**

On the Claude Code events `PostToolUseFailure` and `TaskCreated`, a prompt hook (`type: "prompt"`) that returns `ok: false` has its reason returned to Claude as a tool error, and the turn continues. On `TaskCompleted`, when the event fires on a `TaskUpdate` call, Claude receives the reason as the tool result, and the turn also continues. The `continueOnBlock` setting does not alter any of these three cases.